An IT administrator at a logistics firm has given developers a short list of approved models in Claude Code, Anthropic's agentic coding tool. She worries about two gaps: a developer who leaves the model on its default choice might land on something outside the list, and a developer might add models through personal or project configuration.

Claude Code 2.1.175 added a managed setting for this case, `enforceAvailableModels`. The list she maintains is the `availableModels` allowlist. With `enforceAvailableModels` enabled, that allowlist constrains the Default model as well: if Default would resolve to a disallowed model, Claude Code falls back to the first allowed model. Turning it on also means that user or project settings can no longer widen a managed `availableModels` list. She should order her list with care, since its first allowed entry becomes the fallback.